A bike-sharing operator based in Europe is adding Claude API summaries of rider feedback. The procurement form asks the developer for a fixed monthly fee, a currency, a payment method and a place to check spending.

No fixed fee describes it, because Claude API billing is based on actual monthly usage: a busy summer month and a quiet winter month cost different amounts. All payments are in USD, so the form should name US dollars even though the operator keeps its books in euros.

Credit card and invoicing options are both available. Major credit cards are accepted for standard accounts, and enterprise customers can arrange invoicing. For checking spending, usage tracking is available in the Claude Console at https://platform.claude.com/, and credits and payment methods are managed on its Billing page.